**Q: I called `GET /v1/organizations/rate_limits` on the Claude API expecting one row per model. That's not what came back. What does a row actually stand for?**

A row stands for a rate-limit group, not an individual model. Groups come in two kinds. One is a model family, where a single entry covers the models in that family and names them in its `models` array. The other is an API-surface category, for example the Message Batches API or the web search tool. Whichever kind it is, the entry contains the full set of limiter values that apply to that group, in its `limits` array. So the endpoint gives you one entry per group, with that group's limits collected inside it.